**Choosing the key that routes inference sign-in through the broker**

To have Claude Desktop on 3P sign in for inference through the operating system's identity broker on Windows or macOS, find the feature in use and set its key to `broker`. Amazon Bedrock identity provider sign-in through a proxy uses `inferenceIdpAuthFlow`. LLM gateway single sign-on uses `inferenceGatewayOidcAuthFlow`. Workforce Identity for Google Cloud's Agent Platform uses `inferenceVertexWorkforceAuthFlow`. Those three require Microsoft Entra ID as the identity provider. The Microsoft Foundry inference provider uses `inferenceFoundryAuthFlow`. Only commercial and Microsoft 365 GCC tenants are supported for these brokered flows.